**Does an advisor count as a second pass?**

*I know a one-question-at-a-time agent in Claude Managed Agents shouldn't have checkers regrading its answers. I took that to mean advisors are banned as well. Am I reading it correctly?*

No, the two are distinct. In Claude Managed Agents (beta), an advisor is something the agent consults mid-turn, while it is still working. Using one is a separate design choice and is not counted as an extra checking pass over the answer.

The advice against extra passes targets rosters of solvers, checkers, voters or auditors that redo or grade the same answer, along with client-side re-check loops, extra sessions or extra model calls. You can decide on an advisor for your Q&A, tutoring or support agent independently of that advice.